**Claude's crisis banner mentioned a "safety plan." What is that, and can I use it instead of calling someone?**

A safety plan is a short, personal guide you can turn to when things feel hard. It helps you spot your own warning signs, then lays out what you can do to get through the moment: things that help you cope, people you can reach out to, and ways to make your surroundings safer. It is not a substitute for crisis support. If you're in crisis or thinking about hurting yourself right now, contact a helpline at claude.findahelpline.com, or emergency services if you're in immediate danger. Safety planning is a widely recommended approach to supporting people who experience thoughts of suicide or self-harm.